**I'm writing a parser for the Claude API's service account workspace membership lookup. What does a successful response look like?**

An example 200 response from Get Service Account Workspace Member (`GET /v1/organizations/workspaces/{workspace_id}/service_accounts/{service_account_id}`) has six fields:

```json
{
  "created_by_actor_id": "created_by_actor_id",
  "implicit": true,
  "service_account_id": "service_account_id",
  "type": "service_account_workspace_member",
  "workspace_id": "workspace_id",
  "workspace_role": "workspace_admin"
}
```

Here `implicit` is a boolean, shown as `true`, and `type` is `"service_account_workspace_member"`. The `workspace_role` field carries the service account's role in that workspace; `"workspace_admin"` is just this example's value. The values of `created_by_actor_id`, `service_account_id` and `workspace_id` above are placeholders. The whole thing is a `ServiceAccountWorkspaceMember` object, and fetching it takes an OAuth access token with the `org:admin` scope, not an Admin API key.